**Q: I'm new to this. What stages does the Clinical Trial Protocol skill in anthropics/healthcare go through to get to a finished draft?**

Its workflow has six steps, numbered 0 to 5:

- Step 0, Initialize, collects information about the intervention.
- Step 1, Research, searches ClinicalTrials.gov and finds FDA guidance.
- Step 2, Foundation, writes protocol sections 1-6.
- Step 3, Intervention, writes sections 7-8.
- Step 4, Operations, writes sections 9-12.
- Step 5, Concatenate, combines all sections into the final protocol.

Because numbering starts at 0, the sixth and last step is step 5. An interrupted workflow can continue from any step, and the resulting protocol is preliminary, without official FDA or IRB approval.